**Q: AWS access for Claude Tag: reuse our existing ops credentials?**

No. For cloud APIs such as AWS and GCP, create a dedicated IAM principal for the Claude Tag agent, and give it the narrowest policy that covers the work you expect Claude to do.

The credential in a Claude Tag connector is Claude's account in that cloud, and anyone in a Slack channel where the connector applies can use it through Claude. Claude can never exceed what the key allows, so the policy sets the ceiling on what it can do there. A dedicated principal also keeps the agent's activity separately auditable in the logs and lets you revoke it without affecting anyone else.